Tomás, a data engineer, has built a Claude extension that documents his company's BigQuery table schemas. He wants to bundle it for his analysts and would like the result to land in a folder of his choosing.

The skill-creator skill in Anthropic's anthropics/financial-services repository on GitHub supplies a script for this. It turns a skill, which is a folder holding a SKILL.md file and any bundled resources, into a distributable .skill file. The basic command takes the path to the skill folder:

```bash
scripts/package_skill.py <path/to/skill-folder>
```

An output directory is optional and is given as a second argument. Tomás names `./dist`:

```bash
scripts/package_skill.py <path/to/skill-folder> ./dist
```

In both forms the script validates the skill before it builds anything, so Tomás gets a package only when the checks pass.